Privileges can be escalated across session boundaries when an AI agent reuses secrets left over from an earlier secure session. If the agent has cached keys or credentials and its memory is not properly segmented, an attacker's prompt can make it draw on those secrets to do things the attacker's credentials would never permit. Anthropic's "Zero Trust for AI Agents" guide names this weakness memory-based privilege retention.